**Removed the spiffe-helper sidecar, switched to an in-code token provider, and now the Claude API returns 401. The Idira SWA config is untouched. What changed?**

Possibly the identity being presented. While spiffe-helper fetched the JWT-SVID (the workload's short-lived identity token), Idira Secure Workload Access (SWA) identified spiffe-helper itself. With a token provider, the function your code passes to the Anthropic SDK, your workload does the fetching, and its SPIFFE ID can differ from spiffe-helper's. The Workload Identity Federation rule has to match the workload's own ID.

Open the **Authentication events** tab in the Claude Console and read the failure reason. If it says `match_subject_prefix` and the token's `sub` claim is your workload's SPIFFE ID, update the rule's `subject_prefix` to that value. When the two IDs are identical, the rule needs no edit.